**Approval card for archiving in Claude Desktop**

The approval card is what you get before Claude archives a session in the Claude Desktop Code tab, for example after you ask it to archive sessions whose PRs have merged. Two permission modes are exceptions: in Auto mode and Bypass permissions mode, Claude can archive a session without showing the card. Switch to Manual if you want to be asked.